The general counsel of a small manufacturer wants an AI assistant to review matters the way her department does, but she has no developers and assumes that the project would need months of engineering.

Anthropic's legal team built the Legal plugin for Claude Cowork in an afternoon, without coding anything. According to Anthropic's guide "How teams at Anthropic use Claude Cowork," the team pointed Claude at its actual work product: the memos, the risk frameworks and the policy documents. The resulting plugin consists of markdown files that tell Claude how Anthropic's legal team thinks about risk, reviews launches and structures advice. The guide cites Pike, who describes the project as recursive: he used Claude to build the plugin and now uses the plugin every day to do his job. The materials the counsel would start from are her department's own written documents.